**Briefing: the tools in the Qualia Connect plugin for Claude**

*What the product is.* According to the plugin's listing in the Claude marketplace, Qualia Connect is where the parties to a closing, including real estate agents and lenders, work with their title company. The tagline on the listing reads "Your closings, in conversation."

*What the plugin does.* It connects an assistant to the user's Qualia Connect account. Among the uses that the listing names are finding the orders that need attention and checking the status, tasks and messages of an order.

*What it provides.* The plugin has eleven tools. Sorted by the first word of each name, they fall into these groups:

- Three names begin with "get": `get_current_user`, `get_document` and `get_order_details`.
- Two names begin with "list": `list_orders` and `list_title_companies`.
- Six names each begin with a word of their own: `ask_document_question`, `draft_message`, `missing_functionality`, `place_order`, `send_message` and `show_order_progress`.

The same names can be sorted by the thing that they mention. Orders appear in four of them: `get_order_details`, `list_orders`, `place_order` and `show_order_progress`. Documents appear in two, `ask_document_question` and `get_document`, and messages appear in two more, `draft_message` and `send_message`. The remaining three are `get_current_user`, `list_title_companies` and `missing_functionality`.